Some jobs take many steps, involve your files, and need a long stretch of execution time: sorting a cluttered folder, pulling research into a report, building a slide deck, or analyzing a dataset. Work of this kind is what Claude Cowork was built for. A person on a paid Claude plan (Pro, Max, Ultra, Team, or Enterprise) describes the outcome, steps away, and returns to finished work. Such multi-step tasks consume more usage than a quick question does.